**Deciding whether a streamed answer is complete in PHP**

Before showing a streamed Claude API answer as finished, PHP code needs positive evidence that it is whole. Silence is not evidence: a server that closes the connection partway makes the PHP SDK's stream end with no error. The signal to require is the arrival of a `message_stop` event. A connection reset behaves differently from a server close when the HTTP client is Guzzle 7: it surfaces as `\RuntimeException`, a PHP class that the SDK's `APIException` handler won't catch.